**Flashcards: Claude Console workspace administration**

A workspace separates a project, environment or team inside a Claude Platform organization. Cover each answer and try to recall it.

**Card 1.** Which organization role can create a workspace?
*Only organization admins can create one.*

**Card 2.** Where does creation start, and which page opens next?
*It starts on the Workspaces page, `platform.claude.com/settings/workspaces`. Clicking **Create workspace** opens `platform.claude.com/settings/workspaces/new`.*

**Card 3.** What does the admin supply on that page?
*The admin enters a name, selects a color for visual identification and clicks **Create workspace** again to finalize.*

**Card 4.** You want to look at a different workspace. Where is the control?
*The workspace picker is in the sidebar of pages that belong to a workspace. Files, at `platform.claude.com/files`, is one such page.*

**Card 5.** Can one Console page set both a workspace's spend limit and its rate limits?
*No. Spend limits and rate limits are set on different pages.*

**Card 6.** Which menu item retires a workspace, and can you reverse it?
*Open the workspace's three-dot **More actions** menu and select **Archive workspace**. Archiving can't be undone.*

**Card 7.** What happens to an archived workspace's history?
*The workspace is deactivated, and its historical data is kept for reporting.*

**Card 8.** An Admin API key listing shows keys from a workspace that was archived last month. Is something wrong?
*Nothing is wrong. The Admin API continues to list an archived workspace's keys and marks them as archived.*